Disk space for two databases is a prerequisite of a self-hosted Claude Managed Agents database restore. The backup is loaded into a second database, and the current one stays until you delete it. You also need the old release's archive and settings. If you haven't done so already, prepare the old release's files and turn off idle cleanup before you begin.